Who looks at flagged conversations once a tabletop role-playing narrator app keeps its safety data in its own Google Cloud Storage bucket? The studio does. On a workspace that uses Enterprise Frontier Safeguards (EFS, in beta), Anthropic Human Review is always off, which leaves the review of Safety Cases to the customer's own team.

That team has something it can open, because Transcripts and Safety Cases aren't sealed. They go to the bucket chosen under **Safety Case and Transcript storage** in the Claude Console, called `transcripts_storage` in the Admin API. A second bucket isn't required: the studio can pick the one already selected under **Sealed Safety Data storage** (`safeguards_storage`). The bucket's setup file doesn't give reviewers access to these files, so the studio grants that itself in Google Cloud IAM.